**Q: Cowork on my Windows laptop starts fine, but sometimes a command hangs for ages and fails, with no explanation. The machine doesn't have much RAM. Related?**

It could be. In third-party (3P) deployments, Claude Desktop v18.19841.1 (2026-12-01) changed Cowork's workspace on Windows to take memory as it needs it. That lets the workspace start on computers that are low on memory.

The trade-off shows up afterwards. If memory runs out later, a command can fail after a long wait, or the workspace can stop, and there is usually no message about memory. A clean start and a silent failure therefore don't rule out a memory shortage.